**Q: I've seen review tools invent supporting quotes before. How does the `/tabular-review` skill in the corporate-legal plugin verify its quotes, and how many does it check?**

It spot-checks them against the documents. Each answered cell in a `/tabular-review` table (anthropics/claude-for-legal repository) carries a `quote`, the verbatim supporting text, and a `location`, such as a section number, heading or page. In the normalization pass, Claude re-opens the document at the cited `location` and compares the stored `quote` to the document's text character-for-character. This applies to `verbatim` columns and also to the companion quotes attached to every other column. The rows are a random sample of at least 3–5 rows per column, or 10% of rows, whichever is larger.